**Q: Claude Console key expiration options?**

When you create an API key or an Admin API key in the Claude Console, you choose among three kinds of expiration. The first is a preset, and there are four of them: 3 hours, 1 day, 7 days, or 30 days. The second is a custom duration, for when none of the presets fits the lifetime you want. The third is Never, which creates a key with no end date. One condition can narrow this list: if your organization has a maximum expiration policy, presets and custom durations are limited to that maximum and Never cannot be selected.